An engineer on a travel-booking chatbot tells colleagues that the bot's Claude Platform workspace is now zero retention, because the organization was approved and the terms were accepted. Nobody has created a storage bucket, though, and the workspace still uses Anthropic-managed storage.

That workspace is not on Enterprise Frontier Safeguards (EFS). EFS, the beta form of Zero Data Retention (ZDR) for eligible organizations using Claude's most capable models, requires a bucket of your own. With Anthropic-managed storage, Anthropic holds encrypted copies of the workspace's prompts and responses, and that is the reason such a workspace falls outside EFS.

To put the chatbot on EFS, the team sets up customer-owned storage: a bucket in its own cloud account that receives Sealed Safety Data, the encrypted prompts, responses and model reasoning. The EFS setup guide for the team's platform is the procedure to follow.